A support-tools developer has stored only the ID of one person her team plans to phone through Zoom, not the ID of the list that person belongs to. She asks what she can do with that ID alone.

She can read the record. In the Zoom Auto Dialer API, where such a person is a prospect in a call list, retrieval needs no call list ID, but changing or removing the prospect does. The Zoom plugin for Claude (anthropics/knowledge-work-plugins) lists:

```
GET    /dialer/prospects/{prospectId}
PATCH  /dialer/call-lists/{callListId}/prospects/{prospectId}
DELETE /dialer/call-lists/{callListId}/prospects/{prospectId}
```

GET is `GetProspectbyID`. PATCH updates the single prospect (`UpdateProspect`), and DELETE on the same path deletes it (`DeleteProspect`). Since the last two paths contain `{callListId}`, her tool needs both IDs before it can offer edit and delete actions.